**Do I have to pick between keeping recent messages verbatim and summarizing without blocking the user?**

You can have both. The basic loop for on-demand compaction (Claude Messages API beta, header `compact-2026-09-04`) sends a `compaction` request, then swaps the summarized messages for the returned block. Two variations change how it runs, and they combine:

- **Compaction that keeps recent turns** holds on to the last turns word for word.
- **Compaction in the background** lets the conversation continue while the summary is being written.

One more topic applies if your application sends thinking blocks back to Claude. With either variation, or both together, you also need to account for how compaction interacts with preserved thinking.